Marisa runs the newsletter for a community theater. Each week she drafts the email with Claude, then opens another browser tab to shorten the ticket link, another to make a scannable code for the lobby poster, and later a third to see whether anyone clicked. She wants to stop hopping between windows.

The Bitly plugin addresses this. It is listed in the Claude marketplace at claude.com/marketplace/plugins/bitly, and it lets a person create, track and manage Bitly links and QR Codes directly from Claude without switching contexts. Marisa's three chores line up with those verbs: creating the short link and the QR Code, tracking how the link performs, and managing both afterward. With the Bitly plugin, that work can happen in Claude, where she already writes the newsletter.